**I thought Jackson handled maps just fine. So why can't Claude return translations keyed by language code through my Java class?**

The obstacle is schema derivation. For structured outputs, the Claude Java SDK builds a JSON schema from your class, and a field with a `Map` type comes out with an empty `"properties"` field. Each class must define at least one property for the schema, so the empty result causes a validation error.

```java
static class Greeting {
    public Map<String, String> byLanguage; // empty "properties": validation error
}
```

When the keys are known ahead of time, a class with one `public` field per key gives the SDK real properties to work with:

```java
static class Translations {
    public String en;
    public String fr;
}
```

Keys that aren't known in advance fall under the structured outputs guidance on objects with arbitrary keys.